**Paths and merging in `sandbox.credentials.files`**

Claude Code's `sandbox.credentials.files` is the array of credential files or directories to protect from sandboxed commands. The `path` in each entry uses the same prefixes as the `sandbox.filesystem.*` settings. When several settings scopes define the array, Claude Code merges the arrays from every scope the session loads. One limit remains: `mask` entries from project `.claude/settings.json` and local `.claude/settings.local.json` are dropped.